**What's the endpoint to see all my tunnels through the Claude API?**

Send a `GET` request to `/v1/tunnels`. That is the List Tunnels endpoint of the Claude API's Tunnels API, and it returns a list of tunnels in the response's `data` array.

Keep in mind that List Tunnels, like the rest of the Tunnels API, is in research preview. It may change without a deprecation period, so code that depends on its current behavior can need updating without the usual transition time. Requests also have to carry the header `anthropic-beta: mcp-tunnels-2026-06-22`. The full URL is `https://api.anthropic.com/v1/tunnels`.